Quote turnaround, hit rate and the unbid book are the three measures attached to the quoting step of the RFQ-to-quote chain, Chain 1, in the Claude for Manufacturing plugin. The skill that lists them as its metrics is quote-build, which builds a make-to-order price from the intake form, comparable prior jobs and cost history.